An oncology researcher wants to see finished late-stage studies of pembrolizumab, not only those currently enrolling, and she wants more than a short list.

The `search_clinical_trials` tool handles this. It belongs to the clinical trials MCP server that the clinical-trial-protocol-skill, in Anthropic's life-sciences repository, requires. It searches by:

- `condition`: disease or condition, such as "pancreatic cancer"
- `intervention`: drug, device or treatment, such as "pembrolizumab" or "CAR-T"
- `sponsor`: sponsor or collaborator name, such as "Pfizer" or "NIH"
- `location`: city, state or country, such as "California" or "Boston"
- `status`: "recruiting" (the default), "active", "completed" or "all"
- `phase`: "1", "2", "3", "4" or "early_phase1"
- `max_results`: 25 by default, 100 at most

Because `status` defaults to "recruiting", her search needs "completed", along with `intervention` "pembrolizumab", `phase` "3" and a `max_results` above 25.